**The Apex Innovations example query**

The example query in the Claude Cookbook's Summary Indexed Documents demonstration, a RAG method that ranks documents by their summaries, is "What contract is for the sublessor Apex Innovations, LLC?" The ranking step, which the Python code runs on `claude-haiku-5-5`, scored the correct document 8.0 and gave 0.0 to the other two. In the clause extraction step, coded for `claude-sonnet-5-5`, the answer noted an error in the query: the document names the sublessor as "Apex Innovations, Inc."

```
Initial ranking: [('doc1', 8.0), ('doc3', 0.0), ('doc2', 0.0)]
```